**Keeping monitoring data in customer-controlled cloud infrastructure**

An organization that wants retained monitoring data stored in cloud infrastructure under its own control, while automated safety monitoring still takes place, is looking for Anthropic's Enterprise Frontier Safeguards (EFS). Customer-controlled storage is an option within EFS, and it is paired with the automated monitoring. The offering addresses organizations whose privacy or regulatory obligations make Anthropic-held retention difficult, such as the retention that applies by default to Claude Fable 5.2, Fable 5.1, and Fable 5. Availability arrives in phases starting in Fall 2026.